# Choosing between `forceLoginOrgUUID` and `allowedAdminConsoleOrgUUIDs` for Claude Code

Both keys name your organization in a computer's managed settings, and both concern sign-ins to Claude Code in the terminal when it is managed from the Enterprise Admin Console. They cover different cases.

| What the developer does | Effect | Key that limits it |
| - | - | - |
| Signs in to another organization set up the same way, on a computer with no managed settings | That organization's settings and its OpenTelemetry collector apply instead of yours | Either key |
| Signs in to your organization while still signed in to a Claude apps gateway, on a computer with no managed settings | Sessions stay on the gateway without your settings, and the sign-in prints `Claude Code still uses the gateway at` | `forceLoginOrgUUID` |
| Signs in with their own Claude account | The organization sign-in ends and the stored copy of your settings is removed | `forceLoginOrgUUID`, not `allowedAdminConsoleOrgUUIDs` |

In the gateway case, `/status` shows `Cloud gateway`, and the **Allow sign-in from Claude Code in terminals and IDEs** switch is no help. In the personal account case, a claude.ai login still starts sessions on the Anthropic API without your settings on a computer that requires the sign-in.

`forceLoginOrgUUID` is not a security boundary, because its check runs on the developer's computer. It doesn't verify the organization of a saved Claude Console key or an Anthropic profile. Both keep working on the Anthropic API unless you also require the sign-in, and under the same condition a saved Console key works at an `ANTHROPIC_BASE_URL` that the developer sets.

A third key, `enforceAnthropicSignIn`, takes effect only when Claude Code can read the managed settings that contain it. Setting it with neither organization key means that no session starts on a cloud provider or a custom base URL.